A developer who needs more than message calls, for example batches, files, or managed agents, and who wants to reach them through native AWS endpoints had an option from May 11, 2026. The launch covered Claude Managed Agents, Agent Skills, tool use, and code execution, together with the Message Batches API, the Files API, and the Messages API in full. All of it came under the name Claude Platform on AWS.